"How Anthropic's engineers turn ideas into AI agents," written by Abby Sticha and dated December 7, 2026, lays out the playbook that Anthropic's forward deployed engineering (FDE) team uses to take an agent from idea to production. It names two failure modes still common at Phase 4, go-live. One is having no single decision owner: several stakeholders each hold part of the decision, so go/no-go stalls. The other is that operations are not ready, with no named owner, rollback trigger, or trained team yet. In regulated settings, the governance documents may also not reflect the new process.